**Python shape of a skipped browser call's result**

*New to this. What does the dict for a browser call I didn't run look like in Python?*

In the Anthropic Python SDK's beta browser toolset, a call skipped after an earlier failure in the same turn is answered with a five-key `tool_result` block. Below, `call` is the skipped `tool_use` block from Claude's response:

```python
{
    "type": "tool_result",
    "tool_use_id": call.id,
    "toolset_name": call.toolset_name,
    "content": "Not executed: an earlier action in this turn failed.",
    "is_error": True,
}
```

The ID and the toolset name are copied from the call. The `content` string is required by the browser use tool, so keep it verbatim. You build this block by hand when running your own loop without the tool runner, and you send it in the same user message as the turn's other results.